**How much of the Form.io API does the Claude plugin's reference cover? Only end-user calls, or admin too?**

Admin calls are included. The formio-api skill in the Form.io plugin is listed as a comprehensive Form.io API reference, and it takes in every endpoint found in the Form.io API Postman collection. Those endpoints span four scopes: platform admin, project admin, runtime/end-user, and PDF. So two of the four scopes are administrative, one is for runtime and end-user endpoints, and one concerns PDF. The skill is part of the library that the plugin bundles with the Form.io MCP server.